# A browser that sits still until Claude finishes its reply

A solar installer's assistant checks utility rebate pages through Claude's browser use tool. In demos, staff notice that the browser stays idle until Claude's whole response has arrived, and they want it to get moving sooner.

The tool runner in Anthropic's Python and TypeScript SDKs, which runs the agentic loop for you, supports early start: a browser toolset call can begin before the response has ended. The browser toolset is in beta. Anthropic's example driver run enables early start by turning on streaming together with the eager flag:

```python
runner = client.beta.messages.tool_runner(
    model="claude-opus-5-6",
    max_tokens=1024,
    tools=[browser],
    messages=[{"role": "user", "content": "Open example.com"}],
    stream=True,
    run_tools_eagerly=True,
)
```

Here `browser` is the driver instance, the object that operates the browser. In TypeScript, the same two settings on `client.beta.messages.toolRunner` are `stream: true` and `runToolsEagerly: true`.